**Worked example: a database migrations plugin for Claude Code**

A developer wants a Claude Code plugin that manages database migrations and has no files yet. Anthropic's plugin-dev toolkit has a command for building plugins from scratch, an end-to-end workflow that resembles the feature-dev workflow. The description after the command name is optional, and the developer supplies one:

```bash
/plugin-dev:create-plugin A plugin for managing database migrations
```

Three planning phases come first. Discovery clarifies what the plugin is for and what it requires. Component Planning decides which skills, commands, agents, hooks and MCP (Model Context Protocol) integration it needs. Detailed Design specifies each component and settles ambiguities.

Phase four, Structure Creation, sets up the directories and the manifest. The toolkit's skill on that subject is plugin-structure, intended for starting a plugin, organizing components or configuring the manifest. It documents the standard directory structure, auto-discovery, the format and fields of `plugin.json`, file naming conventions, `${CLAUDE_PLUGIN_ROOT}` usage, and how commands, agents, skills and hooks are organized. The developer can compare its minimal, standard and advanced example structures and read its two reference docs, component-patterns and manifest-reference. Its triggers include "plugin structure", "plugin.json manifest", "auto-discovery" and "plugin directory layout".

Four phases remain. Component Implementation builds each component with AI-assisted agents. Validation runs plugin-validator along with component-specific checks. Testing confirms that the migrations plugin works in Claude Code. Documentation, the eighth phase, finalizes the README and readies the plugin for distribution.